**Does a whole-novel reader need the most expensive model?**

An editing service feeds entire book series to Claude and gets long continuity reports back. Its founder believes only the priciest model can hold that much text.

Capacity doesn't track price here. These five models all offer a 1M-token context window and 128K max output, while base prices per million tokens (input / output) vary widely:

| Model | Price |
| :-- | :-- |
| Claude Mythos 5 | $10 / $50 |
| Claude Fable 5.2 | $8 / $40 |
| Claude Opus 5.6 | $4 / $20 |
| Claude Sonnet 5.6 | $2 / $10 |
| Claude Haiku 5.5 | From $0.10 / $0.50 |

Claude Mythos 5 sits at the top and is limited to organizations verified through Anthropic's verification programs. The service can choose among the other four without giving up room for input or output.